**Q: In the Braze connector for Claude I saw `get_catalog_item` in one place and `get_catalog_items` in another. I assume one of those is a typo?**

Neither is a typo. The Claude marketplace listing for the Braze connector shows them as two separate tools, one with a singular name and one with a plural name. Together with `get_catalogs`, they make up the three catalog tools that the listing names: `get_catalogs`, `get_catalog_items`, and `get_catalog_item`. Catalogs are among the 16 categories of Braze tools that the connector covers. No catalog tool appears among its listed write tools, since write support is limited to content blocks, email templates, and media library asset uploads.